**Pairing session: removing the download from a Python vision call to Claude**

Noor showed Teo the lines that prepared a picture for Claude Opus 5.6 in the Anthropic Python SDK:

```python
import base64
import httpx2

image_url = "https://platform.claude.com/docs/images/vision-example.jpg"
image_data = base64.standard_b64encode(httpx2.get(image_url).content).decode("utf-8")
```

**Teo:** That is the correct way to build a `base64` source. You fetch the bytes, encode them, decode the result to a string, and pass that string as `data` alongside `"type": "base64"` and a `media_type` such as `image/jpeg`.

**Noor:** So nothing needs to change?

**Teo:** It works as written. The Messages API accepts a second source type, though, called `url`. It takes `"type": "url"` and the image's address. Your picture already has an address, so the script can skip both the download and the encoding:

```python
import anthropic

message = anthropic.Anthropic().messages.create(
    model="claude-opus-5-6",
    max_tokens=1024,
    messages=[
        {
            "role": "user",
            "content": [
                {
                    "type": "image",
                    "source": {
                        "type": "url",
                        "url": "https://platform.claude.com/docs/images/vision-example.jpg",
                    },
                },
                {"type": "text", "text": "What is in the above image?"},
            ],
        }
    ],
)
print(next(block.text for block in message.content if block.type == "text"))
```

**Noor:** The `base64` and `httpx2` imports are gone. Why doesn't the last line simply print the first content block?

**Teo:** Adaptive thinking is always on for Claude Opus 5.6, and the `text` block can come after a `thinking` block. Selecting the block whose `type` is `text` finds the answer wherever it sits in `content`.

**Noor:** And when would I go back to the encoded version?

**Teo:** When the image data itself has to go inside the request, for example for a file that has no URL.